# Navigating the object tree of the Zoom Video SDK

The Zoom Video SDK for Windows is organized as a tree of singletons. A developer does not construct its objects but traverses to them from the root, `IZoomVideoSDK`. The singleton hierarchy guide in the Zoom plugin of Anthropic's knowledge-work-plugins repository reduces the navigation to two directions. From the root, helpers control the local user's own streams, while user objects give access to the streams of other participants.

The tree has a maximum depth of 5, and the guide names three paths that go that far. Camera enumeration runs from `IZoomVideoSDK` through `getVideoHelper()` and `getCameraList()` to an `IZoomVideoSDKCameraDevice`, and finishes at `getDeviceId()`. Raw video of the local user leaves the root by `getSessionInfo()`, continues through `getMyself()` and `GetVideoPipe()`, and ends with `subscribe(delegate)`. Display of a remote participant also begins with `getSessionInfo()`, then follows `getRemoteUsers()` and `user->GetVideoCanvas()` to `subscribeWithView()`.

A branch can be missing if it is requested too soon. The camera path depends on the video helper, and that getter yields `nullptr` until the SDK has been initialized:

```cpp
// WRONG - SDK not initialized
IZoomVideoSDKVideoHelper* helper = sdk->getVideoHelper();  // nullptr!
sdk->initialize(params);
```

Reversing the two lines produces a valid helper.

One object lies off these routes. `IZoomVideoSDKShareAction`, which represents a specific share stream, cannot be found by navigating from a user. The SDK passes it to the `onUserShareStatusChanged` callback, and it is valid only within that callback context.